# Interview Questions on Request Objects in the Anthropic Java SDK, with Model Answers

Each question starts from this Messages request for the Claude API:

```java
MessageCreateParams params = MessageCreateParams.builder()
    .maxTokens(1024L)
    .addUserMessage("Hello, Claude")
    .model(Model.CLAUDE_OPUS_5_6)
    .build();
```

**1. A method receives `params` and runs `params.toBuilder().maxTokens(2048L).build()`. What does the caller's object hold afterward?**

It still holds 1024. The SDK's request and response objects have no setters, and `toBuilder()` leads to a new, modified copy. A strong answer adds that most classes offer `toBuilder()`, but unions and enum-like classes such as `Model` don't.

**2. How would you confirm which undocumented parameters a built request carries?**

Use the underscore accessors. `_additionalHeaders()` shows what `putAdditionalHeader()` added, `_additionalQueryParams()` pairs with `putAdditionalQueryParam()`, and `_additionalBodyProperties()` pairs with `putAdditionalBodyProperty()`. The three `put` methods live on the builder of a params class.

**3. May values from an end user go into those `put` methods?**

No, unless the data is trusted. Such a value can replace one the client sets, such as a header, and both values can be sent if the name was already set on the builder.

**4. Can a Messages request be built with no `messages`, and what happens to it?**

Yes, using `com.anthropic.core.JsonMissing`, which forces a required parameter to be omitted:

```java
MessageCreateParams empty = MessageCreateParams.builder()
    .maxTokens(1024L)
    .model(Model.CLAUDE_OPUS_5_6)
    .messages(JsonMissing.of())
    .build();
```

The outcome depends on the method. `create()` gets an error from the Claude API, whereas `createStreaming()` throws an exception because `messages` was omitted.